**Q: I'm the Owner of our Claude Enterprise org, and my engineer says the MCP tunnel is ready. What do I click, and should Tunnel OAuth configuration be on?**

First get the connector URL, the authentication settings to choose, and any OAuth client ID from your engineer. Then, in claude.ai:

1. Go to **Organization settings > Connectors** and click **Add** or **Add connector**.
2. Select the custom connector option, and select **Web** if asked for a type.
3. Enter the URL, check or enter the name, and choose the authentication settings.
4. Leave **Tunnel OAuth configuration** off and click **Add**.

Ask your engineer one thing beforehand. If the OAuth authorization server is inside your network or its source-IP allowlist blocks Anthropic, these steps are replaced in some cases.